# Quiet omissions in the Usage and Cost Analytics API

Some APIs fail loudly when a request is wrong. The Usage and Cost Analytics API (beta), which reports token usage at `GET /v1/organizations/analytics/usage` and cost at `GET /v1/organizations/analytics/cost`, often returns less data instead. Five behaviors produce this effect.

**Idle combinations.** The `data` field is a list of rows ranked by `order_by`. Each row carries its own `starting_at` and `ending_at`, its dimensions in `group`, and its metrics in `usage` or `cost`. A combination without usage or cost has no row at all. The legacy Usage and Cost API returned oldest-first time buckets, empty ones included, whose `results` entries mixed dimensions and metrics.

**Bad filter values.** A misspelled `models[]` name, an unknown workspace ID or an unknown API key ID matches nothing. The legacy API returned an error for unknown API key and workspace IDs. Each filter list takes up to 100 values.

**Data that has not arrived.** Every response has a `data_refreshed_at` timestamp. Usage after it is missing or partial, and usage before it might be as well. If no part of the range has data available, the timestamp is `null` and `data` is empty.

**Departed organizations.** A parent organization, using a `read:analytics` key created at the parent level, can report through either endpoint across its child organizations (those linked under it), and rows are summed across them by default. Membership is evaluated when the request is made. A child that has left contributes nothing for any period, while a current child contributes even its usage from before it joined.

**HIPAA readiness.** Parent-level reports skip child organizations that have HIPAA readiness enabled, and the response contains no notice of the exclusion.